**Q: What tools does Claude's bioRxiv connector expose, and where does the data come from?**

The bioRxiv connector, which links Claude to the bioRxiv and medRxiv preprint servers, provides nine primary tool calls:

- `search_preprints`
- `get_preprint`
- `get_categories`
- `search_published_articles`
- `search_biorxiv_publications`
- `search_publisher_articles`
- `search_by_funder`
- `get_content_statistics`
- `get_usage_statistics`

Together they cover preprint discovery, metadata for a single preprint, subject categories, publication outcomes, funder searches and platform-wide statistics. On the provider side, the connector queries the official bioRxiv/medRxiv RESTful API, which serves metadata stored in their PostgreSQL database.